**Finding out who created a Bedrock agent**

The creator of a Claude Managed Agents agent on Amazon Bedrock (beta) can be read from any version of the agent object, because the value does not change between versions. An IAM role appears as `role_actor` with `arn` and `role_id`, and an IAM user as `iam_user_actor` with `arn` and `iam_user_id`. An account's root user is a `root_user_actor` carrying only `arn`. Someone signed in through an identity provider is a `person_actor`, described by `issuer` and `subject`. The field is `created_by`; null there means that no creator is on record.